**`ANTHROPIC_GOOGLE_CLOUD_BASE_URL` receives the Google token in `ant`**

`ANTHROPIC_GOOGLE_CLOUD_BASE_URL` replaces the URL that the `ant` CLI calls on Claude Models on Google Cloud (Anthropic managed), and the flag `--google-cloud-base-url` does the same job. The address given this way is sent the caller's Google token. For that reason a value left over from earlier work should be unset. This applies to the latest `ant`, 1.43.0 or later.

```bash
unset ANTHROPIC_GOOGLE_CLOUD_BASE_URL
```